Campers planning a weekend use a terminal assistant that lets Claude request a weather lookup. The developer wants to show everything Claude wrote for the camper to read, and nothing else. His current loop prints each item of the reply, so the lookup request appears on screen alongside the prose.

In a Claude Messages API response, `content` is an array of typed blocks. Prose arrives in blocks whose `type` is `text`, while a tool request is a `tool_use` block. One `jq` filter prints the text of every text block and skips blocks of other types:

```bash
echo "$response" | jq -r '.content[] | select(.type == "text") | .text'
```

The variable `response` is the JSON captured from a non-streaming cURL call, and `-r` strips the JSON quotes. A script that wants only the earliest text block uses `first(.content[] | select(.type == "text")).text` instead.